Safeguards that cover ordinary Claude API requests also cover the call that writes a conversation summary, so on-demand compaction (beta header `compact-2026-09-04`) can be declined. To learn which policy category was involved, read `stop_details` on the response. The application's next step is to proceed with its unsummarized history, exactly as it would if the call had finished without producing text. The textless case is reported as `stop_reason` `"end_turn"`, while the declined case is reported as `"refusal"`.